Bookkeeping software reconciles bank statements on Claude Sonnet 5.6 and escalates stubborn mismatches to Claude Opus 5.6, then returns to Sonnet for the wrap-up. The developer assumed that each model would see the other's earlier reasoning, but only the escalation step appears to have it.

That matches how thinking blocks, the parts of a response that hold the model's reasoning, carry over between these two models. Blocks written by Claude Sonnet 5.6 carry over to Claude Opus 5.6, which is the only other model they reach. The reverse doesn't hold: a conversation that moves from Claude Opus 5.6 to Claude Sonnet 5.6 doesn't keep the Opus model's reasoning.

One practical design is to have Claude Opus 5.6 state its findings in the visible reply, or to let it finish the wrap-up itself when that reasoning matters.